An **Apply** button on a row whose title ends in **HIPAA configuration**, on the **Organization settings > Data and privacy** page of a Claude Enterprise organization, means that the unified HIPAA configuration isn't applied yet. That configuration is the organization setting, for customers with a Business Associate Agreement, under which an Owner can turn on Claude Code cloud sessions and Remote Control. Only the Primary Owner can apply it, and the action can't be undone. If the button is grayed out for the Primary Owner, hovering over it shows the reason.